Where does a program state its name and version when it asks a server for its tools? Dana, a QA engineer preparing test messages for a Model Context Protocol (MCP) server, had been placing those details at the top level of the message, beside the method name.

The MCP 2026-07-28 schema's example `tools/list` request carries such client metadata inside `params._meta`:

```json
{
  "jsonrpc": "2.0",
  "id": "list-tools-example",
  "method": "tools/list",
  "params": {
    "_meta": {
      "io.modelcontextprotocol/protocolVersion": "2026-07-28",
      "io.modelcontextprotocol/clientInfo": {
        "name": "ExampleClient",
        "version": "1.0.0"
      },
      "io.modelcontextprotocol/clientCapabilities": {}
    }
  }
}
```

Three keys appear there, each prefixed with `io.modelcontextprotocol/`. They hold the protocol version, the client's name and version, and the client's capabilities, which are an empty object in this example. Dana can copy the shape and replace `ExampleClient` and `1.0.0` with her test harness's own values.